**What a "PARTIAL view" notice means in Claude Code**

A "PARTIAL view" notice indicates that only the truncated first page of a file came back, because the whole file was larger than the token limit allowed. The notice replaced a hard error on May 19, 2026, when Claude Code 2.1.145 shipped. It comes from the Read tool and applies when a whole-file read goes over that limit.